# Onboarding conversation: first steps with a self-hosted Managed Agents environment

A new engineer and her mentor discuss self-hosted sandboxes in Claude Managed Agents (beta), on the Claude API.

**Priya:** What do I create first?

**Marco:** The environment, which is the queue your sessions wait in. In the Claude Console, open the Environments page, click **Create environment**, and pick **Self-hosted** under **Hosting**. The Python SDK does the same and returns an object with an `id`:

```python
import anthropic

client = anthropic.Anthropic()
environment = client.beta.environments.create(
    name="self-hosted", config={"type": "self_hosted"}
)
print(environment.id)
```

**Priya:** Then I code a worker to serve the queue and run the tool calls?

**Marco:** You don't have to. The Python, TypeScript and Go SDKs each include a prebuilt one, and so does the `ant` CLI. Providers such as Modal, Daytona and Cloudflare also have their own platform guides.

**Priya:** How do I get `ant`?

**Marco:** On macOS, `brew install anthropics/tap/ant`. On macOS, Linux or WSL, this works:

```bash
curl -fsSL https://platform.claude.com/install/ant.sh | sh
ant --version
```

**Priya:** I already have Go.

**Marco:** With Go 1.26.11 or later you can build from source. The binary lands in `$(go env GOPATH)/bin`, so put that on your `PATH` if it's missing:

```bash
go install github.com/anthropics/anthropic-cli/v2/cmd/ant@latest
export PATH="$PATH:$(go env GOPATH)/bin"
```

**Priya:** My home PC runs Windows.

**Marco:** Install it inside Windows Subsystem for Linux (WSL) using the curl command. If you sign in with the CLI there, run your code in WSL too, so that it finds the sign-in. The host for the `ant` worker itself must be Linux or macOS with `/bin/bash`.